Items (1) through (3) of the client-side compaction prompt for Claude Fable 5.1, the instruction an application uses to summarize a long conversation itself, cover the history of the work. Item (1) keeps difficulties or problems that arose and how each was handled or resolved. Item (2) keeps possibilities, options, or approaches that were raised, tried, or set aside, along with why. Item (3) keeps anything asked for, decided, agreed, ruled out, or established as a preference, constraint, or boundary, and requires it to be stated exactly. Three more items complete the list of six.